Consider an application that prompts Claude for a choice, receives a paragraph, and runs pattern matching over it to learn which option was picked. The parsing step reveals a design problem, because structured intent is being reconstructed from free-form text. On the Claude API, the remedy is to declare that structure up front and let Claude express the choice as structured arguments. In other words, the regex gives way to a tool call whose schema describes the decision.